Human teams working in a shared workspace such as Slack can collaborate with agents by tagging in Claude. The Anthropic product that provides this is a shared workspace agent named Claude Tag. In the article "Zero risk isn't the job: a CISO's guide to agentic AI," Deputy CISO Jason Clinton places Claude Tag at the system service account end of his agentic identity spectrum.